The Gainsight Community MCP connects a Gainsight Customer Community to Claude and is listed in the Claude marketplace as Gainsight (Customer Communities). According to that listing, users can do three things through natural language: surface unanswered questions, identify content gaps and pull engagement trends. All three draw on the user's own connected Customer Community.